A support operations manager notices that bug reports sit in the team chat until somebody remembers to assign them, and production spikes wait for whoever is awake. She wonders whether an AI helper could pick these up unprompted.

Devin, Cognition's autonomous AI software engineer, can work this way, according to a claude.com article dated July 10, 2026. It can watch a Slack channel and jump into an issue without being tagged. It can also monitor production and triage a spike on its own.

These abilities are part of Cognition's founding bet that agents should run in the cloud for hours at a time, which Silas Alberti, its SVP of Research, says Claude Fable 5 makes fully viable. When Devin gets one of these right, Alberti says, it feels "like a real engineer on the team."